Tomasz, a QA engineer, logs finished manual checks by pressing a button in a pane that his Claude Code mod draws. A mod is a plugin whose code adds interface to Claude Code. He runs two local sessions side by side and presses in both, and his total comes up short: he counted eleven presses, but the saved number says ten.

The cause is a race in `$.store`, the saved storage that all local sessions running the mod share. Reading with `$.store.get` and then writing with `$.store.set` is not atomic. Suppose both sessions read 9, each adds one, and each writes 10. The second write replaces the first, so one press disappears. Tomasz can make this less likely by giving each item its own key, or by reading the key again immediately before he writes. Re-reading narrows the gap, but a write that lands between his `get` and `set` is still lost.